**Q: My vendor's pricing page says nothing about an API. Where would the Small Business plugin's build-connector skill even look for one?**

The skill's discovery file notes that most modern SaaS has an API even when the pricing page doesn't mention it, and it gives Claude three steps. First, WebFetch `docs.<vendor>.com` or `developer.<vendor>.com`, where most vendors publish API docs. If neither resolves, search the vendor's support knowledge base for "API" and check the owner's account settings for an API key section, which proves an API exists even when it's undocumented. If there's still nothing, check the vendor's community forum for integration questions, since an API often surfaces there before official documentation. In Anthropic's skill, a found API is context only and never a build path.